A developer who streams calls to `strict: true` tools on Claude Fable 5.2, Claude Mythos Preview or another model numbered 5.5 or lower may come across Claude API notes about strict tool inputs that were written for later models alone. Such notes appear in two guides, the one called "Fine-grained tool streaming" and the one called "Streaming messages".